**Q: I keep seeing "Bundle" in the Claude Tag API. Is it just a group of prompts?**

It's broader than prompts. A Claude Tag Bundle, represented in the Claude API by the `BetaClaudeTagBundle` object, is a named set of access that Claude can use in a Slack channel or a Slack workspace. That access covers five kinds of things: connectors, Plugins, repositories, credentials, and domains. A Bundle can also carry optional `instructions` for Claude, which may be why it looked like a prompt group, but its defining job is to package access under one name for Slack use. The endpoint that creates a Bundle is in beta and needs `experimental-claude-tag-2026-10-21` in the `anthropic-beta` header.